The backend of a podcast-analytics dashboard stores Claude's sandbox ID and discards it as soon as the timestamp in the response passes. Users keep losing their working files far sooner than the developer expected.

The dashboard uses the code execution tool on the Claude API. When Claude runs code, the response includes a top-level `container` object with an `id` and an `expires_at` timestamp. That timestamp is a shorter rolling value, and it doesn't report the container's 30-day limit. Containers expire 30 days after creation, and a request carrying the ID inside that window restores a container that was checkpointed after about 5 minutes of inactivity.

The fix is to record when each container was first created and count 30 days from that moment. Within the window, the backend keeps passing the stored `id` in the `container` request parameter.